An advisor is about to tell a retired client that a fund will never ask her for more money, because one system shows nothing left to pay. That system may simply not track the figure.

The `alts-brief` skill in Anthropic's Claude for Financial Advisors plugin guards against this reading with the rule "A zero is not the same as 'not reported.'" A figure that comes back empty or zero from a platform that doesn't carry it is marked "not available", never `$0` or `0%`. The reason is the message a zero sends: "$0 unfunded" tells an advisor the commitment is fully drawn, which is a different and possibly wrong statement. Claude is told to put a zero in a cell only when the platform reports it as a real value for that field.